**Recalling past discussions and drafting from them in Claude**

A Claude user who wants to recall what was said in an earlier discussion, link ideas from separate conversations, or produce useful drafts and next steps from past talks can look to a plugin that advertises those abilities. The plugin is Areta, and its Claude marketplace listing says that connecting it makes all three possible. The conversations in question are ones captured with the user's wearable, which Areta turns into memories.